**The Prior Authorization Review Skill and Its Intake Stage**

Anthropic's GitHub repository anthropics/healthcare contains a Claude Code skill for reviewing prior authorization (PA) requests, found at `plugins/healthcare/skills/prior-auth`. It is aimed at health insurance payer organizations: Medicare Advantage, Commercial and Medicaid MCOs. The skill processes PA requests that providers send in and checks medical necessity against coverage policies. Its output is a draft recommendation only. A human must review it, and the payer stays responsible for every final authorization decision.

The first stage, Subskill 1 "Intake & Assessment" (`references/01-intake-assessment.md`), handles six jobs as one consolidated unit. It gathers the request details, validates the provider's credentials and the medical codes, searches for applicable coverage policies, extracts clinical data and maps it to policy criteria, assesses medical necessity, and produces a recommendation of APPROVE, DENY or PEND. The skill's README narrows that last step: in default mode the AI recommends APPROVE or PEND and never DENY, and the decision logic can be configured in `rubric.md`.

Everything begins with four groups of input. Member information covers name, member ID, date of birth and state. The requested service has a type (Procedure, Medication, Imaging, Device, Therapy or Facility), a description, CPT/HCPCS procedure codes and ICD-10 diagnosis codes. The ordering provider is identified by a 10-digit NPI. Clinical documentation arrives as pasted notes, an uploaded file or a summary.

Procedure codes are checked with a custom MCP connector if one is available. Without one, the skill uses WebFetch on the CMS Physician Fee Schedule as the primary resource, CMS NCCI Edits as the secondary, and the NUCC Provider Taxonomy at taxonomy.nucc.org for reference. WebSearch and WebFetch are limited to those official CMS and NUCC sites.